**Ordering a request so the repeated part can be reused**

Stable content first, changing content last: that is the layout a Claude API request needs for prompt caching. In a returns-support app, the instructions and the policy are identical in every call, so they open the request. The customer's question differs each time, so it closes the request. Between the two sits a marker telling the API where the cached part ends. That marker is the `cache_control` field, attached to the final block that should be cached, which here is the policy.